At a tax-preparation platform, an admin insists that she flagged a customer as qualifying in the Claude Console last week. A Java developer fetches the customer's record through the Claude API, sees no trace of it, and prepares to redo the work.

His request may not be able to show it. The flag is a mark of eligibility for Enterprise Frontier Safeguards (EFS). To confirm one, he retrieves the user profile with the `platform-efs-attestation-2026-11-05` beta and reads `policy_attestations`, named `policyAttestations` in Java and PHP and `PolicyAttestations` in C# and Go. Without that beta the field might be empty, so such a response can't confirm a mark.

He should also accept an entry whose type is `unspecified`. A mark made in the Console might have that type, and it still counts.